A maintainer of an open-source directory of agent hosting tools is writing the entry for Anthropic's hosted agent service. The directory has a column for US health-data eligibility. He wonders whether the answer differs by component, so that the containers might qualify even if another part doesn't.

The product is Claude Managed Agents, currently in beta, and one answer covers all of it: Managed Agents is not eligible for HIPAA. That status applies to all Managed Agents sub-features. Cloud environments, the `type: cloud` configurations that give each session an isolated Linux container, are included.

He therefore needs no per-component breakdown and can enter "not eligible" once. He should keep this column separate from zero data retention (ZDR). Managed Agents is ineligible for ZDR too, but that status carries an exception for self-hosted Managed Agents under Legacy ZDR.